A type mismatch can show up at compile time when C# code passes tools both to a Claude API message request and to a token counting request. The cause is that the two `Tools` properties use different unions. On `MessageCreateParams` the union is `ToolUnion`, while on `MessageCountTokensParams`, the parameter object for `client.Messages.CountTokens`, it is `MessageCountTokensTool`.